Fetching one plugin marketplace from a shell takes a URL that ends in the marketplace's ID, a version header and a bearer token:

```bash
curl https://api.anthropic.com/v1/organizations/plugin_marketplaces/$MARKETPLACE_ID \
    -H 'anthropic-version: 2026-10-21' \
    -H "Authorization: Bearer $ANTHROPIC_API_KEY"
```

The version header has to be present because the optional `anthropic-beta: ce-plugins-2026-09-01` header is omitted. This curl command calls Get Plugin Marketplace in the Claude API's Plugins API, which works for Claude Enterprise organizations only and not for those with HIPAA readiness enabled.